Documented, auditable and transferable are the three qualities a growing startup's systems should have once institutional knowledge is written into them. Before that can happen, someone must find the knowledge that exists only in the founder's head or in workflows nobody has documented. Finding it and codifying it is what Anthropic, in "The Founder's Playbook: Building an AI-Native Startup," calls the fundamental challenge of delegating the operational layer during the Scale stage.